The effort setting of the Claude API, written `output_config: {effort: ...}`, trades thoroughness against token efficiency, and turning it down has three visible results in an agent. Claude makes fewer tool calls and consolidates the ones it does make. It writes less preamble, meaning less lead-in text. Its confirmations also become terser.